**Our Linux managed settings file for Claude Desktop already defines the connection. So an unknown key on an older version is harmless for us, I think?**

Not entirely. When `/etc/claude-desktop/managed-settings.json` sets a connection and also holds a key that the installed Claude Desktop version doesn't recognize, the file still applies, but two side effects remain. First, a device that uses the Enterprise Admin Console goes back to the file's settings at its next launch. Second, features that need Claude Desktop to read every key of the file can stay off. Automatic deletion of idle sessions is one such feature.

To avoid both, update Claude Desktop on the device first, and add the key to its file afterward.